**Claude Code setups that block the ZDR eligibility prompt**

Turning telemetry off, routing Claude Code through a Claude apps gateway, or running it through a cloud platform each prevents one particular prompt from working. A single one of these conditions is enough to stop it. The affected prompt is the one that has Claude Code write the code for the Claude Platform end-customer eligibility check for zero data retention (ZDR):

```text
/claude-api customer-zdr-eligibility
```